**What does an agent get out of the Celigo connector, according to Celigo?**

Business context is the benefit Celigo names. Its listing in the Claude marketplace says the connector exposes two things, Celigo's connectivity and its composite services, and that these are backed by hundreds of connectors. The stated purpose is "to give agents real business context for the problems they solve." Note the two uses of the word "connector" here: the Celigo connector is the single item added to Claude, while the hundreds of connectors belong to Celigo, whose automation platform is integrator.io, and stand behind the connectivity and services being exposed.